So that a Claude Code plugin keeps running when nobody has created its `.claude/plugin-name.local.md` settings file, a bash script can assign built-in values instead of failing. In the sample, those values are `ENABLED=true`, `MODE=standard` and `MAX_SIZE=1000000`, set whenever `[[ ! -f "$SETTINGS_FILE" ]]` is true, after which execution continues without an error. This is how the complete example in the parsing-techniques reference of the plugin-settings skill, in Anthropic's plugin-dev toolkit, handles an absent file.